Whether EU AI Act analysis applies to an AI system can turn on any single one of three connections. Deployment within the EU/EEA is one, being offered to EU/EEA users is another, and producing outputs that affect people in the EU/EEA is the third. Meeting all three is not necessary. The ai-inventory skill, part of the ai-governance-legal plugin in Anthropic's claude-for-legal GitHub repository, applies this test when a system is added and calls it "EU nexus".